No price change and no rework of the thinking or tool choice settings: that describes a Messages API upgrade to Claude Opus 5.6 when the current model is Claude Opus 5.5. The upgrade still has two first checks. One is whether the code modifies earlier turns of a conversation, and the other is the new model's data retention requirement. A request that breaks either rule can return a 400 error on `claude-opus-5-6`.